**Q: How does the S&P Global tear-sheet skill deal with dates and companies that have odd fiscal years?**

Two of its Data Integrity Rules cover this. Rule 3 of the tear-sheet skill (S&P Global plugin, anthropics/financial-services) tells Claude to note the fiscal year end or reporting period and not to assume that calendar year equals fiscal year. Market data, such as stock prices and market cap, should include an "as of" date. Rule 4 says not to mix reporting periods. Its example is a tear sheet with FY2023 revenue and LTM (last twelve months) EBITDA, where the two figures have to be labeled distinctly.